`@zoom/appssdk` is the NPM package name of the Zoom Apps SDK, with its package page at https://www.npmjs.com/package/@zoom/appssdk. Its changelog is kept on the releases page of the GitHub repository zoom/appssdk, at https://github.com/zoom/appssdk/releases. The migration guide in the Zoom plugin's zoom-apps-sdk skill lists both addresses as resources for upgrading SDK versions and handling deprecations.